Dana runs a nightly build bot whose account is moving from one team's area to another's. She knows the bot's ID and wants to see everywhere it belongs, attach it to the new area and detach it from the old one.

Since she starts from one service account, the Anthropic Python SDK's beta resource `client.beta.organization.service_accounts.workspaces` fits. It has three methods:

```python
ws = client.beta.organization.service_accounts.workspaces
ws.list(service_account_id)
ws.add(service_account_id, **params)  # params: request fields
ws.remove(workspace_id, service_account_id=service_account_id)
```

`list(service_account_id, **params)` sends GET /v1/organizations/service_accounts/{service_account_id}/workspaces and returns `SyncPageCursor[BetaServiceAccountWorkspaceMember]`. `add` sends POST to the same path and returns one `BetaServiceAccountWorkspaceMember`. `remove` sends DELETE /v1/organizations/service_accounts/{service_account_id}/workspaces/{workspace_id} and returns `WorkspaceRemoveResponse`. In that last call Dana passes the workspace ID positionally and must name `service_account_id` as a keyword.